**Troubleshooting: a Managed Agents research job finds nothing on the web**

*Symptom.* A Claude Managed Agents session, driven from the Python SDK, is asked for current prices but gets no pages or search results.

*Check 1: the tools are switched off.* The built-in toolset entry on the agent uses `default_config` for its permission policy and `configs` to disable individual tools. An agent created with this entry has both web tools off:

```python
{
    "type": "agent_toolset_20260401",
    "default_config": {"permission_policy": {"type": "auto"}},
    "configs": [
        {"name": "web_fetch", "enabled": False},
        {"name": "web_search", "enabled": False},
    ],
}
```

A job that depends on live data needs `web_search` and `web_fetch` enabled, so change both values to `True`.

*Check 2: the environment lists no hosts.* An environment's networking type can be `limited`. In that mode the two web tools can contact only hosts named in `allowed_hosts`. With an empty list, even enabled tools come back with no page and no search result. Add the sites that the job reads. Be aware that each host you add becomes reachable from the sandbox as well as from the web tools.

*Check 3: the sites aren't known ahead of time.* The remaining mode is `unrestricted`. Its reach is broad: the entire sandbox gets full egress (outbound network access), not just `web_search` and `web_fetch`. If you are setting this up for someone else, present the option with that warning and let them decide. When it is chosen, leave secrets and sensitive files out of the sandbox.